Someone reviewing an organization's Claude bill after Anthropic's seat type migration will no longer find seats named Standard or Premium. Those two seat types are being retired on Claude Enterprise plans and converted in place to one usage-based seat, with no admin action needed to trigger the change. The billing line items reflect the conversion by carrying the new seat type name, "Claude Enterprise".